The Rula Connector for Claude lets a user search for mental healthcare by specialty and by insurance carrier, then browse the licensed providers who fit their needs. Rula says these providers can see a patient as soon as the next day. That timing comes with a condition, since availability varies by location and insurance. The connector is not for use in emergencies.